Every tool in a crossword-helper app answers instantly. Its developer would like each reply to say plainly whether it succeeded, and asks whether doing so drags in the machinery for slow jobs.

It doesn't. On the Claude Messages API, the first `tool_result` of any tool that the application runs can carry `status: "completed"` or `status: "failed"`. Such a call isn't async, and it doesn't need the wait tool (`wait_20261101`), which is required once `messages` contain a running or late result.

```json
{ "type": "tool_result", "tool_use_id": "toolu_01", "status": "completed", "content": "5 words match A?P?E." }
```

A block with `status` can't also have `is_error`, and a `failed` result needs non-empty text.

One exception matters if the app ever sends such conversations through batch processing: there, a `tool_result` block can't have a `status` field at all, whether the value is `completed`, `failed` or `running`.